The builder of a home-brewed astronomy newsletter tries prompts from the terminal, then moves the good ones into application code. She wants both routes aimed at the same Google Cloud project and workspace without maintaining two configs.

Claude Models on Google Cloud (Anthropic managed) handles this with two environment variables. The SDK client, which is in beta, and the `ant` CLI both pick them up:

```bash
export ANTHROPIC_GOOGLE_CLOUD_PROJECT="my-project-id"
export ANTHROPIC_GOOGLE_CLOUD_WORKSPACE_ID="wrkspc_01AbCdEf23GhIj"
```

The first holds the Google Cloud project ID. The second holds the workspace ID, which starts with `wrkspc_` and is listed in the Claude Console under **Settings > Workspaces**.

One caution applies to the terminal side. An `ant` version without support for this offering ignores these variables, then either uses another configured credential against the Claude API or fails with an authentication error. She updates `ant` to the latest version first.